ADITUS Evo, the MCP connector in the Claude marketplace that joins AI assistants to the ADITUS Evo event platform, lists six bulk-delete tools. Each name ends in `_bulk`, and together they cover events, exhibitors, articles, article groups, selections and ticket badge layouts. The listing gives their names as follows:

```
delete_events_bulk
delete_exhibitors_bulk
delete_articles_bulk
delete_article_groups_bulk
delete_selections_bulk
delete_ticket_badge_layouts_bulk
```